A team lead at a logistics company reviews a dispatch assistant built on the Claude API. Its developers scattered reuse markers through the request by guesswork, and one sits just after a line that prints the current time, so the stored work rarely matches the next call.

Effective prompt caching starts with identifying which parts of a request stay consistent across multiple calls, then placing cache breakpoints to maximize reuse while minimizing cache invalidation. A breakpoint is `cache_control` set to `{"type": "ephemeral"}`, and the cache is used only if everything up to and including it is identical. The team sorts its content: tool definitions and system prompt rarely change, while the time and the driver's question always do. They mark the last tool and the system prompt block, move the time into a message after those breakpoints, and stay within the limit of four.